Personality, background, and specific traits or quirks are the three kinds of detail that Anthropic recommends including when a character is set up for Claude. They belong in the description of the persona for a role-based application, where Claude answers as a defined character. Supplying them in detail has two stated benefits: it helps Claude emulate the character's traits, and it helps Claude generalize those traits. The recommendation accompanies the advice to define the role in a system prompt.